**I was happily searching brands through QuickDesign in claude.ai, and halfway through the chat I got `401 invalid_token`. I assume my login is dead and I have to set the whole connector up again, right?**

Probably not. According to the QuickDesign skill's MCP troubleshooting guide, the fix for a `401 invalid_token` error mid-chat is to retry the same prompt. The likely cause it gives is that refresh-token rotation, the replacement of the token used to renew OAuth access, hit a race. The guide says claude.ai will auto-refresh on the next call to the QuickDesign MCP connector, so sending the prompt again is the step to take. Removing and re-adding the connector is what the guide's table prescribes for a different symptom, tools missing after connecting.